**If an agent use case runs into an authorization or transport question, how does the MCP Agents Interest Group handle it? And does it write anything down?**

The Agents Interest Group of the Model Context Protocol (MCP) treats these as cross-cutting concerns and coordinates with the relevant groups. That applies when an evaluated agent use case raises questions about tasks, transport, events, skills, authorization, metadata, or external interoperability. Its charter names two related groups, the Transports Working Group and the Tasks and Events Working Group. Documentation is also part of its scope: the group documents agent-backed MCP use cases, its findings, and any recommendations that it produces.